**Routes that require `self-hosted-2026-12-01`**

`self-hosted-2026-12-01` became an additional required beta in version 0.20.0 of self-hosted Claude Managed Agents for four reads under `/cma-server/`:

- `sessions/{id}/sandbox`
- `sessions/{id}/egress`
- `environments/{id}/sandbox_options`
- `admin/model_requests/{message_id}`

Each returns `400` without it. Add the value to the `anthropic-beta` header of those individual requests, and keep it out of your client's defaults. A deployment on 0.17.0 or earlier should add it only after the upgrade.